The manifest file is the fallback route for deploying Claude for Outlook, in which an IT administrator uploads the add-in's manifest directly. Use it when a deployment from the store has not taken effect: if the add-in does not appear for people 72 hours after you deployed it from the store, deploy it from the manifest file instead.